Not every tool result gets a round of reasoning. With interleaved thinking (reasoning between tool calls, part of adaptive thinking), a model such as Claude Sonnet 5 determines which results need more thought, and it frequently does no thinking where the next call is plain. The case to fix is a different one: a result deserved analysis, such as weekly sales of 20, 35 and 61, and the agent hurried past it. One correction for that haste is higher effort.